**Memory stores in Claude Managed Agents, and how to look one up**

A memory store in Claude Managed Agents is a named container that holds agent memories. Each store is scoped to a workspace. In the Claude API the resource is called a `memory_store`.

An agent gets at a store through its session. You attach the store to a session by listing it in the session's `resources[]`, and the store is then mounted as a directory. The agent can both read from that directory and write to it.

Application code can also ask the Claude API about the store itself. The beta endpoint for this is named Retrieve a Memory Store, and it uses the GET method:

```
GET /v1/memory_stores/{memory_store_id}
```

The path has a single parameter. `memory_store_id` is a string that identifies the store to retrieve, and such IDs take the form `memstore_...`. The lookup is by ID; the store's name is not a path parameter.

What comes back is a `BetaManagedAgentsMemoryStore` object, and its `type` field has the value `"memory_store"`.

These two routes serve different parties. The mount made through `resources[]` is how the agent in a session reads and writes its memories as a directory. The GET request is how a developer's program fetches the object describing one particular store, given its `memstore_...` ID.